A startup's key-cleanup script labels any API key with an empty workspace value as belonging to the Default Workspace. That shortcut was built on Claude API version `2023-06-01`, where the Admin API returns a `null` `workspace_id` in two cases: keys scoped to the default workspace and keys scoped to the organization.

Version `2026-10-21` removes `workspace_id` from API keys and returns `scope`, so the `null` check has to go. A default-workspace key now carries that workspace's real ID in `scope.workspace_id`, while an organization key has a `scope` of `{"type": "organization"}`.

The script needs the Default Workspace's ID to compare against. It calls List Workspaces with `include_default=true`, takes the workspace named `"Default"`, and keeps its ID. A key belongs to the Default Workspace when its `scope.workspace_id` equals that ID.